**Q: We pushed our plugin blocklist to every laptop in `managed-settings.json`, yet someone still added that marketplace on claude.ai. Is this a bug?**

It's expected behavior. Where the marketplace lists (`strictKnownMarketplaces` and `blockedMarketplaces`) are enforced depends on where you set them. When they live in a managed settings file, an OS-level policy, or another managed source, Claude Code enforces both lists wherever it reads that source. claude.ai doesn't read it.

For claude.ai to check marketplaces that members add from a git repository, set the lists in the claude.ai admin console as server-managed settings, which requires an Owner role. Even then, claude.ai won't re-check the marketplace your colleague already added, since it was added before the lists were set there.